"Meeting Details with Event Subscription", a guide in the partner-built Zoom plugin for Claude in anthropics/knowledge-work-plugins, pairs each of its four Zoom webhook events with the action an app takes on receiving it. On `meeting.started` the app updates status and notifies users. On `meeting.participant_joined` it tracks attendance, and on `meeting.participant_left` it logs the departure time. When `meeting.ended` arrives, the app finalizes its records and triggers post-processing.